**Decision Guide: Does a Request Fit MegaScenes' Vocal Remover Plugin?**

MegaScenes makes Vocal Remover, a Claude marketplace plugin that separates songs. Three questions help to match a request to it.

**1. Is the request one that the plugin is meant for?** The plugin includes a component named `vocal-remover`, whose description says to use it whenever a person asks for any of the following:

- the vocals removed from a song
- a karaoke or instrumental version
- an a cappella, meaning the singing without accompaniment
- a song split into stems, meaning the separated parts of a recording

According to that description, the component delivers the result as a finished file.

**2. Where is the song?** Vocal Remover splits songs from the user's MegaScenes library. The plugin's other component, Megascenes Vocal Remover, connects to megascenes.com.

**3. How many parts are wanted?** The plugin offers two splits.

| Split | Result |
|---|---|
| Two files | The instrumental and the vocals |
| Six stems | The song divided into six parts |

MegaScenes describes the two files as being for karaoke, covers, practice and remixes. Someone who asks for a backing track to rehearse a cover is asking for an instrumental version, which is one half of the two-file split. Someone who asks for an a cappella wants the vocals, the other half. A person who asks for the song in more parts than those two is asking for stems, and the plugin's stem split produces six.